A consulting firm's developer writes a script to back up the documents that staff attach to claude.ai chats. It saves one download as `deck.pptx`, and the presentation software refuses to open it. A text editor reveals only the words from the slides.

The script calls the file content endpoint of the Claude Compliance API, which serves Claude Enterprise data. claude.ai stores certain chat attachments as extracted text, as happens with some Word, PowerPoint, and PDF uploads. For those attachments the endpoint returns the extracted text, and the original file is not included in the Compliance API.

This affects some uploads of these formats, so the script should not assume from a file's name that the response holds the original document. It should save extracted text as text. When the firm needs the original deck, that copy must come from somewhere other than the Compliance API.